Hana passed her ethics test last spring and considers the subject finished. Now she has registered for the California bar and wonders whether her old notes on client secrets and billing still hold.

The `bar-prep-questions` skill in the Law Student plugin of Anthropic's claude-for-legal repository lists professional responsibility among the areas where tested rules diverge. According to the skill, the MPRE, the professional responsibility exam, tests the ABA Model Rules, while California tests the California Rules of Professional Conduct. The skill says the California rules diverge on three topics: confidentiality, conflicts and fees.

Notes written for the MPRE follow the ABA text, so those three topics are where Hana should check them against the California rules. The skill classes California professional responsibility questions as jurisdiction-specific, which means it tells Claude to treat California's rule as the correct answer and to state that.